**Q: My friend's `/ship` commits and pushes to GitHub by itself. Mine won't, and I use Claude Code through Amazon Bedrock with a GitLab repo. Why the difference?**

The host and the way you access Claude both matter. On GitHub, everyone who has `/ship` gets its commit, push, and replies.

On GitLab, Bitbucket, and Azure DevOps, those actions aren't available with a Claude API key or in a HIPAA-ready organization. They're also not yet available through a Claude apps gateway or a cloud provider such as Amazon Bedrock, which is your case.

Such sessions can still get a review and a limited watch, a watch being Claude's ongoing work on the pull request. Commit, push, and open the merge request yourself, then type `/ship`.